`organization_compliance_restricted`, an error code on a 403 `permission_error` from the Claude Compliance API, means that one of the organizations the key reaches does not allow that kind of project to be deleted through the Compliance API. It occurs on deletes in the new projects experience. The request cannot tell whether the project exists, and it deletes nothing. Do not retry it. If the content has to be deleted, contact your Anthropic representative.